**Feature Walkthrough: A Chat App's Controls and the Thinking Signature**

Picture a writing assistant on the Claude API using Claude Opus 5.5, a model with preserved thinking. Every `thinking` block it returns is signed against the conversation so far, and the reasoning survives only if that prefix comes back unchanged. Here is how the app's features fare.

*Regenerate, rewind, branch and restore checkpoint.* None of these counts as an edit. Automatic retries are equally safe, as is the pencil icon that lets a user revise the latest turn and resubmit it.

*Model picker.* Switching models leaves the prefix alone. A separate model check decides whether the current model can read a block.

*Long chats.* Server-side threshold compaction and context editing never register as edits, because the API compares the conversation as the app sent it.

*Tool registry.* The app emits `tools` in varying order and attaches `cache_control` markers. Both are harmless. The toggle that enables a citation tool midway is different, because it changes the tool set. Express it with `tool_addition`, and withdraw a tool with `tool_removal` while leaving its entry in `tools`.

*Prompt header.* This Python line is an accidental break:

```python
system = f"You are a writing assistant. Message number: {turn_count}."
```

The counter changes the system prompt on every request, as a date or live state would. Remove it. Drift from converting messages through an SDK or the app's domain model and back is the same kind of accident and should be removed too.

*Style reminder and word-count footer.* The app injects a reminder on each turn and strips it afterward, and it re-renders a footer of current state at the tail. Both are fixable with the append-only recipe. Tail state belongs in new turns, with earlier ones left as sent.